When a request travels through an application and involves a model request to Claude followed by a tool use, the full record of that request is called a trace. The model request is one step in it and the tool use is another, and each such step is called a span. These terms come from a standard that is vendor-neutral and that most observability platforms support: OpenTelemetry, which the Claude API and the Anthropic SDK use.